**Q: I was reading the init settings for Zoom's Meeting SDK React Native wrapper and assumed `logSize` is an iOS option, like the ReplayKit one. Is that right?**

No, `logSize` is the Android field. The Wrapper API Reference in the Zoom plugin (a partner-built Claude plugin in Anthropic's `knowledge-work-plugins` repository) labels four init config fields by platform, and all four are optional:

```ts
logSize?: number                    // Android
bundleResPath?: string              // iOS
appGroupId?: string                 // iOS
replaykitBundleIdentifier?: string  // iOS
```

You were correct about `replaykitBundleIdentifier`, which is for iOS along with `bundleResPath` and `appGroupId`. Those three iOS fields take strings. `logSize` differs in both respects: it takes a number, and it is the only init field that the reference marks as Android.